**Q: The top of the first letter to buyers shows the deal's code name and a confidentiality mark, right? I'm asking about the process-letter skill.**

A: Yes. In the process-letter skill from Anthropic's Investment Banking plugin (GitHub repository anthropics/financial-services), the header of an initial process letter or of IOI instructions carries the date, the deal code name and the marking "Confidential". The letter is addressed to the prospective buyer. IOI means indication of interest, the first-round submission in a sell-side M&A process. This header is specified in Step 2 of the skill's workflow and comes before the letter's six body sections, which begin with the Introduction.